# Why did our Claude Code request counts rise after an upgrade?

*Our team exports Claude Code telemetry through OpenTelemetry. After upgrading, the dashboards show more requests, more tokens, and higher costs. Did usage change?*

It may not have. From v2.1.349, Claude Code logs requests that earlier versions sent without logging. A dashboard that crosses that version can therefore show higher request counts, token totals, and costs because more of the traffic is now recorded.

*Which requests are newly logged?*

The added `api_request` events fall into two groups. The first is cancelled or failed responses, which are marked with the `request_status` attribute. The second is background requests, such as model validation, quota checks, and API key checks.

*How do we keep the background checks out of our numbers?*

Use the `query_source` attribute. To exclude those checks from a count of requests or of active users, filter out events whose `query_source` is any of these values:

* `"model_validation"`
* `"quota_check"`
* `"verify_api_key"`

*Does this matter for alerts?*

The common alerts on Claude Code metrics watch for cost spikes, unusual token consumption, and high session volume from specific users. The first two read cost and token figures, which are among the figures that can rise at v2.1.349. If a cost or token alert fires right after you upgrade from an earlier version to v2.1.349 or later, check whether the added logging explains the increase before treating it as a change in how people work.